Greater capacity to build and support voice AI products across engineering, research, and customer support came from Claude workflows that shared one foundation, Anthropic's case study reported. That foundation had two parts: skills, meaning reusable solutions written as SKILL.md files for the whole company to use and improve, and Model Context Protocol (MCP) infrastructure linking Claude Code to everyday work systems. The company running its workflows on this common base was Deepgram.